**String keys, field names, timestamps: what are the gotchas when building request bodies inside anthropic-sdk-ruby?**

CLAUDE.md in that repository lists three. First, request bodies in the Anthropic Ruby SDK are symbol-keyed, so string keys in a user's hash should be normalized once, at the boundary; a stray `"model"` string key once duplicated that field on the wire. Second, the names sent over the wire come from `Converter.dump`, so the API receives `format`, not `format_`. Third, a `Time` value goes out in RFC 3339 form by way of `iso8601`, and never through `to_s`.